**Why a Sonnet thread moved to Opus in Slack**

A thread running on Sonnet that receives `@Claude !fast` ends up on the newest Opus model available to the user, with the reply stating which one. Threads using an Opus model see no model change. The cause is that Claude Tag's fast mode runs on Opus models. Being on Opus is not sufficient, though, because replies get faster only when the particular Opus version supports fast mode. This applies on Team and Enterprise plans once an Owner has allowed the feature.